**`claude_desktop_allowed_folders_changed`**

`claude_desktop_allowed_folders_changed` (`ClaudeDesktopAllowedFoldersChanged`) appears in the Compliance API activity feed when an organization changes the folder lists used by the Claude Desktop option "Allow only the folders on the list". The entry includes folder counts, but those counts do not have to differ between `previous_value` and `current_value`. They can stay the same across a real change, for example when one folder replaces another or when a folder is made read-only.